Roughly $0.05 for every minute of assistance, two to three weeks of integration work, and four hours of training per support agent: these are the estimated costs of adding Zoom co-browsing help to a form. The per-minute figure is for the Zoom SDK and is given as an approximation. All three estimates come from the Form Completion Assistant use case of the Zoom plugin, published in the anthropics/knowledge-work-plugins repository.